# Troubleshooting: "only when the call's tool is a custom tool that the request defines"

**Product:** Claude Messages API, async tools

**Symptom:** A 400 `invalid_request_error` such as this one:

```text
messages.2.content.0: a `tool_result` can set `status: "running"`, or follow an earlier result of the same call, only when the call's tool is a custom tool that the request defines.
```

**Read the path first.** The path, here the first block of the third message, locates the call's running result, the `tool_result` with `status: "running"`. That block may be many turns old. The error can appear even when the failing request sends no new result, so look up the call at the path and check which tool it used.

**Case 1: the tool isn't a custom tool.** Calls to the wait tool or the bash tool, for example, can't be async. Edit `messages` so that one final result replaces the call's results, and send that result once the tool has finished.

**Case 2: the custom tool's definition is missing.** Restore the definition and keep sending it on every later request, including after the call has ended. The requirement lasts as long as the running result is in `messages`. Deleting just a late result (one that follows an earlier result of the same call) changes nothing, since the running result needs the definition as well.

**Related error: `Tool names must be unique`.** This 400 error also concerns tool definitions and occurs when two entries in `tools` share a name. The wait tool is always named `wait`, so a custom tool named `wait` collides with it. Give the custom tool a name of its own, and rename its earlier calls in `messages` to match.